`risk_detection.serve: true`, when you set it yourself, tells a self-hosted Claude Managed Agents server to offer risk detection, the feature that flags risky agent sessions. With that explicit value, the server doesn't start in any of these cases:

* `retention_age`, the time that reviews and past checks are kept, is under `672h`.
* The settings file has a `mail` section, and only one of `mail.username` and the password is set.
* The server is set up for several tenants.